A beekeeping cooperative already runs one agent that summarizes hive inspections, and this spring it wants a second that plans honey deliveries. The volunteer who codes for the cooperative needs help starting the new one and a safety review of the old one.

Both jobs have a subcommand in the `claude-api` skill, the Agent Skill that gives Claude reference material on the Claude API and Claude Managed Agents (beta). For the delivery planner, which doesn't exist yet, she scaffolds it:

```text
/claude-api managed-agents-onboard
```

For the inspection agent, she compares its settings with the guide "Secure your Managed Agents deployment":

```text
/claude-api managed-agents-secure
```

The second subcommand belongs to the skill bundled with Claude Code. It needs a current Claude Code version, the `ant` CLI set up for the agent's workspace, and the agent's ID. It changes nothing, so any recommended adjustments are hers to make.